**New to this. My request has an `mcp_toolset` plus two tools I defined myself. Do all three get `eager_input_streaming: true`?**

Only your two. In the Claude API, `mcp_toolset` is a server tool, in the same group as `web_search` and `code_execution`, and `eager_input_streaming` is not a valid field on server tools. The flag belongs on user-defined tools, the ones you describe with a `name`, a `description` and an `input_schema`. On those it stops the API from buffering each argument, so fragments stream as Claude produces them. Set it on your two tools if the request is streamed and your client can deal with invalid JSON, and leave the `mcp_toolset` entry without it.